**The EFS guide for platforms asks "Can end users send open-ended prompts and get open-ended output?" How am I supposed to answer, and what follows from a yes?**

Anthropic provides a test for promptable and non-promptable offerings, and you answer by applying it to your product. A yes classifies the offering as promptable under Enterprise Frontier Safeguards (EFS), which is in beta for customer traffic.

When you also hold the key and bucket, a yes means that every customer has to be eligible for EFS. You onboard each one by getting their user profile approved. That profile is the API record that separates the customer's requests from yours and from other customers'. Only some approved companies can offer EFS for a promptable offering, so ask Anthropic before setup if you're unsure about yours.